An operations manager at a travel company hears that an itinerary agent was refused a connection last week. He wants to know which session it was, what was decided, and whether the rules changed around that time.

The `openshell-policy` quickstart in anthropics/claude-quickstarts keeps a record for questions of this kind. It governs the network access of Claude Managed Agents in NVIDIA OpenShell sandboxes and writes to one ledger. Every proof that a policy stays inside the signed ceiling is a line in it, and so is every decision, stop and change of policy. Every connection that OpenShell allowed or denied is kept beside the ledger. Each entry carries the session and the agent it concerns. In the demo, `make status` and `state/ledger.jsonl` show the decisions, and `state/denied/` holds the refused connections, up to 5 MB a session.